**`anthropic.messages.create` CLIENT span in token counts**

The `anthropic.messages.create` span of kind `CLIENT` is emitted by the Anthropic SDK's OpenTelemetry tracing. It belongs in a token count only for requests that have no API spans. For such a request, sum its `gen_ai.usage.input_tokens` and `gen_ai.usage.output_tokens`. If the Claude API compacts the request's context, also add the same span's `anthropic.usage.compaction.input_tokens` and `anthropic.usage.compaction.output_tokens`. Requests that do have API spans are counted from those instead.